**Why editing a group membership in Anthropic's Terraform provider replaces it**

Pointing an existing membership at a different User, or at a different RBAC (role-based access control) Group, is not an in-place update in the Anthropic Terraform provider, which is in public beta. Terraform destroys the membership resource and creates it again. The two values involved are the String IDs that every such membership must declare: the group's ID, given as `rbac_group_id`, and the User's ID, given as `user_id`. Together they are the required arguments of the `anthropic_beta_rbac_group_member` resource.

```terraform
rbac_group_id = anthropic_beta_rbac_group.example_beta_rbac_group.id
user_id       = "user_01WxYzAbCdEfGhJkMnPqRsTu"
```